**`--aws-sigv4` for retrieving a memory version on Amazon Bedrock**

curl's `--aws-sigv4` option signs a Retrieve a Memory Version request in the beta Claude API on Amazon Bedrock with AWS SigV4 credentials. The option takes `aws:amz:$AWS_REGION:bedrock`, `--user` supplies the access key ID and secret access key, and the `x-amz-security-token` header carries the session token. The call returns one memory version, an entry in a memory's change history.

```bash
curl https://bedrock.$AWS_REGION.amazonaws.com/anthropic/v1/memory_stores/$MEMORY_STORE_ID/memory_versions/$MEMORY_VERSION_ID \
    -H 'anthropic-version: 2026-10-21' \
    -H 'anthropic-beta: managed-agents-2026-04-01' \
    --aws-sigv4 "aws:amz:$AWS_REGION:bedrock" \
    --user "$AWS_ACCESS_KEY_ID:$AWS_SECRET_ACCESS_KEY" \
    -H "x-amz-security-token: $AWS_SESSION_TOKEN"
```